Multi-step coding workflows and cross-functional business processes mark the range of work that AI agents handle, according to Anthropic. What separates an agent from traditional software, in Anthropic's description, is autonomy: the traditional program waits for a person's input, while the agent reasons through a problem, makes decisions and acts by itself. Anthropic draws this distinction in The 2026 State of AI Agents Report.